**Q: Picked the wrong folders when I added a GitHub repo to my Claude project. Fixable?**

Yes. Claude's GitHub integration lets you revise the selection for a repository that's already in a project:

1. Open the project.
2. Select the repository in your project knowledge.
3. Choose the files and folders you want Claude to read.
4. Select **Update**.

Don't confuse **Update** with **Sync now**, which is another control for a repository in project knowledge. **Update** applies a change to which files and folders Claude reads, whereas **Sync now** fetches the latest changes from the repository. For wrong folders, **Update** is the one you want.